`@claude approve` can be posted on your own pull request. Use it when the summary of the **Claude Approvals** check says that you don't count as an approval. Withdrawing that approval means editing or deleting every `@claude approve` comment you posted. Claude Approvals doesn't count an edited comment as an approval, so if you want to approve again later, post a new comment containing only the command.